Setting the format of Claude's reply and validating the calls that Claude makes to tools are separate jobs on Claude Platform, and each has its own setting. For the reply, a request carries `output_config.format`, and that feature is called JSON outputs. For guaranteed schema validation of tool names and tool inputs, a tool carries `strict: true`, and that feature is called strict tool use. Together these two make up structured outputs.